**Where in the Claude API docs do I find the endpoints for vaults, and what do they cover?**

The Vaults API sits in the beta section of the Claude API reference on platform.claude.com, at https://platform.claude.com/docs/en/api/beta/vaults. Its endpoints fall into two groups. The first group manages vaults themselves, and those paths begin with `/v1/vaults`. The second group manages the credentials held inside a particular vault, and those paths are nested one level deeper, under `/v1/vaults/{vault_id}/credentials`, where `{vault_id}` identifies the vault. Because every credential path includes `{vault_id}`, a request about a credential always names the vault that the credential belongs to.